Before a commit is made in Anthropic's Claude Code playground on GitHub, a scan is to be run and whatever it reports is to be fixed. The instruction reads: "Run the private repository's pre-flight scan before committing and fix anything it reports." Claude receives this direction from `CLAUDE.md` in anthropics/claude-code-playground, a repository of Claude Code setups, skills and demos that the Anthropic DevRel team maintains.